**How long an MCP server keeps a task**

A Model Context Protocol server is allowed to discard a task, the handle a client polls for a deferred result, once its time-to-live has run out. That lifetime counts from creation in integer milliseconds, is `null` when unlimited, and MAY be different later in the task's life. The `Task` field that reports it is `ttlMs`:

```typescript
ttlMs: number | null;
```

This definition is from the Tasks extension in SEP-2663 (created 2026-04-27), and the current MCP specification overrides it where they differ.